# Design note: sizing the first tool result for an MCP App

**Constraint.** An MCP App is an interface that Claude renders for a tool call, and it needs the structured content of the tool result to fill itself with data, a step called hydration. In claude.ai and Claude Desktop, two conditions together interrupt this: the result exceeds approximately 150,000 characters, and Claude's code execution sandbox is active. The result is then written to the sandbox filesystem instead of being passed inline to the conversation. The app gets a pointer to the stored file, never hydrates, and does not render.

**Scope.** The figure of about 150,000 characters belongs to claude.ai and Claude Desktop only. Claude Code applies its own limit, counted in tokens: 25,000 by default, adjustable with `MAX_MCP_OUTPUT_TOKENS`.

**Approach.** The initial result should stay lean enough to remain under the threshold. Three techniques do this.

1. *Pagination.* The first result carries a summary or the first page of data, and the user asks for more through follow-up interactions.
2. *On-demand detail.* The widget makes app-initiated tool calls, meaning calls that start from inside the app, to load further data while the user explores. Nothing forces the server to return everything upfront.
3. *Deferred heavy content.* Large blobs such as full document text, base64-encoded images or extensive logs are left out of the first result. Identifiers or previews stand in for them, and a separate tool retrieves the full content when it is needed.